The closing guardrail of the cease-desist skill in Anthropic's claude-for-legal ip-legal plugin is text that Claude is told to reproduce verbatim at the end of the in-chat triage of a received letter:

> This is a triage memo, not advice. The strength assessment above is a first read based on the letter alone — it does not account for facts you haven't told me, registrations I can't verify, or jurisdictional issues. An attorney evaluates before you respond, decide to ignore, or commit to a path.

Non-lawyer users also get the "find-an-attorney" routing paragraph from send mode.